`enabled` is the field in a `configs` entry that switches a web tool on or off in `agent_toolset_20260401`, the agent toolset of Claude Managed Agents. `web_fetch` and `web_search` each have their own entry, so they are controlled individually. Setting the field to `true` is right only when the job as described needs the web. For a general-purpose or open-ended job, both stay at `false`, as in this Ruby fragment from the toolset entry.

```ruby
configs: [
  {name: "web_fetch", enabled: false},
  {name: "web_search", enabled: false}
]
```